**I'm writing our production config for the Claude Code self-hosted runner. Should `--debug-token-dir` and `--api-url` go in it?**

Leave both out. `--debug-token-dir <path>` (`SELF_HOSTED_RUNNER_DEBUG_TOKEN_DIR`) writes live tokens to disk so that you can inspect them. It's unset by default, is for debugging only, and shouldn't be used in production.

`--api-url <url>` sets the API base URL. Its default is `https://api.anthropic.com`, it has no environment variable, and it should be overridden only for testing. Both flags belong to the runner, the process that executes cloud sessions on your hosts in a self-hosted environment, a public beta for Team and Enterprise plans.